# Questions and answers: saving a Claude Code permission policy and confirming it took effect

An Owner of a Claude for Teams or Claude for Enterprise organization enters this JSON under **Organization settings > Claude Code > Managed settings** on claude.ai. It becomes part of the server-managed settings, which Claude Code clients fetch from Anthropic's servers.

```json
{
  "permissions": {
    "deny": ["Read(./.env)", "Read(./secrets/**)"],
    "disableBypassPermissionsMode": "disable"
  },
  "allowManagedPermissionRulesOnly": true
}
```

**What if the editor displays `Errors detected in schema`?**
Saving is still possible. The schema built into the editor can fall behind Claude Code releases, so it may underline something valid. Confirm that the underlined part is a documented setting value or hook event and that it isn't a duplicate key, then click **Save with errors**. Claude Code performs its own validation when it loads the settings.

**How can the Owner see that the deny rules are active?**
Ask a user to restart Claude Code and run `/permissions`. That command shows the user's effective permission rules.

**Which command shows that the policy came from the server?**
Inside a session, `/status` includes a `Setting sources` line. An entry reading `Enterprise managed settings`, followed by `remote` in parentheses, means that server-managed settings apply.

**Why does `/status` sometimes show a `Managed settings (remote)` line?**
A running session displays it after the fetch of server-managed settings has failed. It also appears for some of the reasons Claude Code skips the fetch, for example when the user's shell exports a third-party provider variable or a custom `ANTHROPIC_BASE_URL`. Not every skipped-fetch cause is reported there.